**Q: Am I right that the Remote.com plugin for Claude covers checking webhook signatures, and not just subscribing to events?**

You are right. The remote-api-webhooks skill in the Remote.com plugin is for both receiving and verifying Remote.com webhooks in an integration. On the subscription side, it covers signing up for events with this request:

```
POST /v1/webhook-callbacks
```

It also covers building the receiver, meaning the part of your integration that accepts incoming webhooks. For verification, the skill deals with the X-Remote-Signature HMAC, the signature that a receiver checks. Subscribing, building a receiver and verifying that HMAC are all listed as occasions to use remote-api-webhooks.